The default below-level profile in the science reference of Anthropic's `k12-lesson-differentiation` skill is used when no formative assessment data is available. It assumes a student who has observational access to the phenomenon but cannot yet name the mechanism, and who likely holds at least one common misconception for the DCI (disciplinary core idea). This student can produce an observation but needs structure to connect it to a model or CER (claim, evidence, reasoning) independently. The proximate conceptual prerequisite may not be secure.